**Q: Why is `outcome_evaluations` coming back as an empty list on my Bedrock sessions? Did I forget to switch outcomes on?**

You did not miss a setting. Amazon Bedrock does not support Claude Managed Agents outcomes. The session object returned by the beta `POST /anthropic/v1/sessions` endpoint still includes `outcome_evaluations`, an array of `BetaManagedAgentsOutcomeEvaluationResource` entries that holds per-outcome evaluation state, but on Amazon Bedrock the list is empty unless the session already holds one.

That exception matters when you write a client. An empty array is the normal result on Amazon Bedrock, but your code should still accept a non-empty list rather than assume that the field is always `[]`.